To give a whole team the same starting point without a shared project, an admin can bundle the common instructions and reference material into a skill or plugin and distribute it to all users. The team's common files go in whatever repository or file sharing tool is already in place. Anthropic recommends this approach after a move from Claude Enterprise because projects are stored per computer, with no sharing between users, in Claude Desktop on a third-party provider (Claude Desktop on 3P).